An IDE integration where Claude fixes a bug in place needs a way for the model to open files and change them. So does a pipeline that documents code automatically, a converter that turns files from one format into another, or a reviewer that improves the code it reads. On the Claude API, the feature suited to all of these is the text editor tool, which a request provides under the name `str_replace_based_edit_tool` and which lets Claude work directly with a code base.